A language-tutoring app runs on Cloud Run, and its developer is about to write a script that downloads the platform's public signing keys and uploads them so that Anthropic can verify the app's identity tokens.

The script is unnecessary. Workload Identity Federation (WIF) defaults to the `discovery` mode of the issuer's `jwks` field, in which Anthropic finds the key set (JWKS) itself. It fetches `<discovery_base or issuer_url>/.well-known/openid-configuration`, reads `jwks_uri` from that document, and retrieves the JWKS from there.

```json
{ "type": "discovery", "discovery_base": "https://..." }
```

`discovery_base` is optional and is set when the discovery URL differs from `issuer_url`. The mode requires an identity provider that serves a standard OIDC discovery document on the public internet. Most managed providers support this, among them Cloud Run, EKS, GKE, GitHub Actions and Entra ID.